**Q: I switch between my phone, the desktop app and Claude Code all day. Where can I actually have Claude send files to my connected apps?**

Claude's connector file transfers are generally available on the web, Claude Desktop, iOS, Android, and Claude Code. There is one exception inside that list: Claude Code on the web is not included. So Claude on the web has the feature and Claude Code has it, but the web version of Claude Code does not. Your plan matters as well as the surface. Transfers are on for Pro, Max, and Ultra plans, they work in chats only on the Free plan, and an owner has to turn them on for Team and Enterprise plans.